**Q: My understanding is that the Bird plugin only lets Claude send messages from addresses I've already set up. Is that right?**

No, Bird claims more than that. Its Claude marketplace listing says Claude "doesn't just send through Bird — it can own the endpoints", meaning the addresses, numbers and trunks that communication runs through. For email, Bird says Claude can claim a durable email address for its agent in one call and then answer what arrives at that address. So the agent does not depend on an address you created beforehand: by Bird's description, Claude obtains one itself through the plugin and handles the incoming mail as well as the outgoing.